A print shop's internal settings screen has an Edit button for the job-queue agent's server login, and the developer wants it to change the label, the notes and the requested permissions alike.

Only part of that is possible for a `wag` credential, the workload authorization grant type in Claude Managed Agents (beta). Updates can touch `display_name` (`displayName` in Java and PHP, `DisplayName` in C# and Go) and `metadata`. The fields inside `auth`, such as `mcp_server_url`, `scope` and `aud_tenant`, are immutable.

A permissions change therefore needs a replace flow in this order:

1. Record the credential's current values.
2. Archive or delete the credential.
3. Create a new one with the changed field.

Recording comes first because an archived `wag` credential has no value for `scope`, `aud_tenant` or `issuer`.